**Does plan-payroll calculate its own cash forecast, or does it lean on something else?**

It relies on another skill. In Step 1 of the plan-payroll skill from Anthropic's Small Business plugin, Claude invokes cash-flow-snapshot and passes in the forecast horizon and the payroll date. What comes back is a 30/60/90-day forecast, named risk flags, a summary in chat and an XLSX spreadsheet. The cash-flow-snapshot skill owns the forecast math, the confidence bands and the fallback to CSV data, and plan-payroll's instructions tell Claude not to rebuild any of that inside the chain.